**Got `session.status_idle` with stop reason `requires_action`. Is that an error? Should I bail?**

Normally it isn't an error, so stay on the stream. In Claude Managed Agents, `stop_reason.type` of `requires_action` says that the agent has paused for something only your client can send. Typical cases are a tool call that needs approval, answered with a `user.tool_confirmation` event, and a custom tool call that your code runs, answered with a `user.custom_tool_result` event. Send the answer and continue reading events instead of breaking out of the loop.

One exception applies to self-hosted sandboxes: if the session is idle with `requires_action` and no call is pending for you to answer, the worker failed its claimed work item, and waiting won't fix it.